The need for more comprehensive data and research on emotionally intelligent AI led Alan Cowen to start a company in 2021 with the goal of advancing that field. He set it up to build AI systems that are optimized for human wellbeing. That company, as Anthropic's customer case study recounts, is Hume AI.